**Troubleshooting: looking for Claude Opus 5.5 details in the wrong place**

*I opened the system card to find the prompt that Claude Opus 5.5 uses on claude.ai.*
Go to the Claude Platform release notes instead. The system prompt for Claude Opus 5.5 on claude.ai and the Claude apps is published at https://platform.claude.com/docs/en/release-notes/system-prompts/claude-opus-5-5. The system card (https://www.anthropic.com/claude-opus-5-5-system-card) has another subject: how Claude Opus 5.5 was evaluated for safety and what deployment decisions were made for it.

*My prompt caching estimate used another model's rate.*
Cache read prices differ by model, so a percentage borrowed from elsewhere can be wrong. On Claude Opus 5.5, a cache read costs $0.20 per million tokens, which is 5% of the $4 base input price. A 5-minute cache write costs $5 per million tokens, and a 1-hour cache write costs $8. When comparing models, consult https://platform.claude.com/docs/en/about-claude/pricing. That Pricing page carries the full list of prices, covering prompt caching rates as well as batch discounts.

*A teammate asked whether our model string is an alias or a pinned snapshot.*
Claude Platform explains these terms on its "Model IDs and versioning" page, found at https://platform.claude.com/docs/en/about-claude/models/model-ids-and-versions, which describes the workings of IDs, aliases, and pinned snapshots. Check the platform too, because the Claude Opus 5.5 ID varies. The Claude API, Microsoft Foundry and Claude Platform on AWS use `claude-opus-5-5`, while Amazon Bedrock uses `anthropic.claude-opus-5-5`.